**The structure of "Claude with Google Cloud's Vertex AI"**

Claude Academy, at academy.claude.com, offers a course titled "Claude with Google Cloud's Vertex AI". It has eight topic sections and a closing assessment, in this order:

1. Accessing Claude with the API
2. Prompt evaluation
3. Prompt engineering techniques
4. Tool use with Claude
5. Retrieval Augmented Generation
6. Features of Claude
7. Model Context Protocol
8. Agents and workflows
9. Final assessment

Each of the eight topic sections closes with its own quiz, and the Final assessment consists of the final assessment quiz, which brings the total to 9 quizzes. The course also lists a completion badge.

The opening section, "Accessing Claude with the API", starts with lessons on accessing the API, Vertex AI setup and making a request. It continues with multi-turn conversations, system prompts, temperature and response streaming, and its last two lessons cover controlling model output and structured data.

"Prompt evaluation" comes second, ahead of the material on prompt engineering. It uses the short form "eval" for evaluation. After an introductory lesson, it presents a typical eval workflow, generating test datasets and running the eval. Two lessons on grading follow, one on model based grading and one on code based grading. A learner who takes the course in its listed order therefore studies making requests through Vertex AI and then evaluating prompts before reaching tools, retrieval or agents.